**Strict parsing can break a permission handler**

A parser that throws on any value outside a fixed list is the wrong design for permission checks in Claude Managed Agents (beta). Clients are expected to keep working when a tool-use event holds something they do not recognize. Two fields call for this tolerance. One is the policy name, `type`, inside the `evaluation` object. The other is the code attached to `ask` and `deny` outcomes under `auto`, named `reason_code`, or `reasonCode` in Java and PHP and `ReasonCode` in C# and Go.